**Sequence: from a linked science lesson to finished documents**

Suppose a teacher gives Claude a URL to a science lesson and asks for tiered versions. The science reference of the `k12-lesson-differentiation` skill, part of the anthropics/k12-teacher-skills repository, calls this Scenario B2 and lays out the following order of work.

1. **Fetch and read.** Claude retrieves the page content before anything else. If the fetch fails or returns unusable content, it reports the error clearly and asks the teacher to paste the lesson text or upload the file; it must not quietly invent a lesson.

2. **Confirm the lesson's features.** As with an uploaded file (Scenario B), Claude checks the grade level, the Performance Expectation (PE), the anchoring phenomenon, the structure and phases, and which practices (SEPs) and crosscutting concepts (CCCs) are foregrounded.

3. **Continue to Step 2, "Ground in standards".** A successful fetch finishes Step 1 only. The reference treats skipping Step 2 after a URL fetch as the same critical failure as skipping it for an uploaded lesson.

4. **Choose the grounding route.** With the Learning Commons Knowledge Graph connected, Claude uses the Science section of `references/learning-commons-kg.md`, and it passes the relevant jurisdiction in the Knowledge Graph call when Step 0 has established the state. Without that connection, Claude works from best knowledge and adds the disclaimer footer to the teacher plan.

5. **Produce the set of documents.** Rule R1, Output structure, calls for 1 integrated teacher-facing lesson plan and 3 pure student-ready worksheets. Writing 3 separate per-level lesson plans is ruled out, and so is producing 3 documents that each blend teacher notes with student tasks.